The upload form in a film production tool rejects anything that isn't a CSV, so coordinators keep re-exporting budgets, edit lists and location photos. Its developer needs to know how far the restriction can be loosened.

Claude's code execution tool has a Python environment that processes many kinds of files uploaded through the Files API, including:

- CSV
- Excel, both .xlsx and .xls
- JSON
- XML
- Images in JPEG, PNG, GIF or WebP format
- Text files such as .txt, .md and .py

An Excel budget, an XML edit list, WebP scouting photos and Markdown call notes can all go in as they are. The procedure doesn't change with the format. In the Python SDK, upload the file, put the block below in the user message content beside a text instruction, and include the code execution tool in the request.

```python
file_object = client.files.upload(file=Path("budget.xlsx"))
block = {"type": "container_upload", "file_id": file_object.id}
```